**`sensitivityLabels` behind a Claude apps gateway**

`sensitivityLabels`, the local Microsoft 365 connector's list of blocked Microsoft Purview labels, needs preparation when a Claude apps gateway serves your Claude Desktop settings. Upgrade every gateway replica to Claude Code v2.1.321 or later before you add the field, because an earlier gateway won't start if the field is present. In the gateway's policy, write `managedMcpServers` as a YAML list and not as one quoted string. When more than one policy has a Microsoft 365 entry, add the labels to each of them.